**Hyphens, and the one field with underscores**

Coming from Python, Oskar types underscores by habit. While setting up a Claude Code skill, a `SKILL.md` file of instructions, he writes `allowed_tools` in the YAML frontmatter at the top. He then sees `when_to_use` in a colleague's skill and concludes that either style works.

It doesn't. Claude Code skill frontmatter field names use lowercase words separated by hyphens, such as `disable-model-invocation` and `allowed-tools`. The single exception is `when_to_use`, which is written with underscores and gives extra context on when Claude should invoke the skill.

```yaml
---
description: Summarize the open TODO comments
when_to_use: When the user asks what work is left
allowed-tools: Read Grep
disable-model-invocation: false
---
```

The spelling matters because Claude Code ignores a field it doesn't recognize without reporting an error, so Oskar's `allowed_tools` line would have done nothing.